**Q: Tool policy entry, TS Agent SDK. Does `name` take `mcp__records__delete_record` or just `delete_record`?**

Just `delete_record`. The `name` field of `McpServerToolPolicy`, the per-tool entry in an in-process MCP server's `tools` list, holds the bare name that you passed to `tool()`. Leave off the `mcp__<server>__` prefix. The full type in the TypeScript Agent SDK is:

```typescript
type McpServerToolPolicy = {
  name: string;
  permission_policy?: "always_allow" | "always_ask" | "always_deny";
  org_max_permission?: "allow" | "ask" | "blocked";
};
```

Only `name` is required. On an in-process server, `always_allow` and `org_max_permission` are both ignored, so `always_ask` and `always_deny` are the settings to choose between. The list works with Agent SDK v0.3.301 or later and Claude Code v2.1.301 or later.